**Worked Example: Making a Hard Question Checkable in an MCP Server Evaluation**

The mcp-builder skill's MCP Server Evaluation Guide, in Anthropic's anthropics/skills repository, wants questions that are hard for an LLM using an MCP server's tools, yet have answers that can be checked exactly. This example shows how the two aims fit together.

Suppose an author has a question where it is difficult to decide which tools to call. The guide encourages such questions, along with ambiguous ones, to force the LLM to potentially make mistakes or misinterpret. It insists that a single verifiable answer must still exist.

Checking is done by direct string comparison, so the answer has to be one value that needs no special formatting or complex, structured output. The author has two convenient options, both of which the guide allows for questions requiring deep understanding rather than surface-level knowledge. One poses the complex idea as a True/False question requiring evidence. The other uses multiple choice, where the LLM must search different hypotheses.

Whenever an answer could be written in many formats, the question must specify the format. The guide's sample wording includes "Respond True or False." and "Answer A, B, C, or D and nothing else."

Both versions go into the XML output format, where an `<evaluation>` root contains `<qa_pair>` elements, each with a `<question>` and an `<answer>`. The question text and answers below are placeholders:

```xml
<evaluation>
   <qa_pair>
      <question>Your question here. Respond True or False.</question>
      <answer>True</answer>
   </qa_pair>
   <qa_pair>
      <question>Your question here. Answer A, B, C, or D and nothing else.</question>
      <answer>C</answer>
   </qa_pair>
</evaluation>
```